**Letting analysts use their own machines under CMEK**

Agronomists at Ingrid's seed company keep copying Claude's scripts out of the chat and running them by hand on their laptops and a field-data server. Ingrid is the Owner, and the company uses customer-managed encryption keys (CMEK).

Claude Science can run that code on those machines itself, provided the key doesn't cover only some workspaces. Ingrid changes these settings:

1. In **Organization settings > Claude Science**, she turns on **Members' computers**, which is off by default for CMEK organizations.
2. For the server, she leaves **SSH** on and turns on **Desktop** in **Organization settings > Claude Code**. **Desktop** also applies outside Claude Science.

If the company keeps **Chat and Cowork unified** off or has zero data retention for Claude Code, she sets up Claude Science in Cowork first. Members must send their messages from the Claude desktop app.